**Using a dashboard or task board inside a Claude chat**

Checking off a task, filtering a dataset or changing a setting can happen right in a Claude conversation when a connector opens a live app there. Some connectors go beyond text responses and show interfaces such as task boards, dashboards or design tools. What a person does in these apps runs under the permissions granted at the time the tool was connected. Connectors with this capability are called interactive connectors.